On her first day with a data team, a new analyst is told to log in to the Claude Console and try a few requests before touching the codebase. She has the Console open and doesn't know where the testing tool is.

The tool is Playground, and in the Claude Console it is located under Build. She goes to Build and selects Playground, and the Playground page shows its templates, which cover features like code execution and web search. If a teammate tells her to look for Workbench, that is the old name: Anthropic renamed Workbench to Playground. From this page she can try a model or an API feature without writing code, and each run shows her the full SDK request and the API response.